`name` and `title` serve different readers in a Model Context Protocol (MCP) `Tool`, the definition of a client-callable tool in the 2026-07-28 schema. The required `name` is meant for programmatic or logical use, and it acts as a display name only as a fallback (past specs also used it for display). The optional `title` is for UI and end-user contexts, and should be easy to understand even for people who don't know the domain's terminology. One tool might pair the `name` `get_weather_data` with the `title` "Weather Data Retriever".